Capitec's AI guardrail set-up has two parts. First, at the time of the Claude case study on the South African bank, no model could reach a system that writes data, so Claude queries read replicas instead. Second, every query passes through a proxy that estimates what the query will cost and rejects anything too expensive. Capitec built that proxy itself and released it as open source.